Two colleagues at a podcast studio disagree. Dmitri wrote the server that sends audio clips for summarising, and Leila wrote the client app that forwards them to a model. After a malformed clip caused a crash, each assumed that checking the messages was the other's job.

Their exchange runs on Sampling in the Model Context Protocol (MCP), where a server requests an LLM completion through a client. The 2026-07-28 specification assigns the job to both: client and server alike SHOULD validate message content. Each message MUST have a `role` of `"user"` or `"assistant"` and a `content` field holding one block or an array of blocks, such as:

```json
{
  "type": "audio",
  "data": "base64-encoded-audio-data",
  "mimeType": "audio/wav"
}
```

Sampling is deprecated from protocol version `2026-07-28`; new implementations SHOULD NOT adopt it, and existing ones SHOULD migrate to LLM provider APIs.